*A contractor offered to run our thinking-block replay using their company's Claude API key. A key is a key, right?*

Not for this measurement. When you replay captured conversations to test preserved thinking, the check that binds each `thinking` block to its earlier conversation on models such as Claude Sonnet 5.5 and later, the key has to come from the same organization as the capture. A capture replayed under another organization's key is not diagnosed, so the run tells you nothing about whether your harness edits its history.

The ideal setup is a dedicated key or workspace inside the organization that produced the captures. Run `drop_block_probe.py` with that key.